**Q: I'm new to administering Claude Tag. I wasn't even adding a gateway, just an authorization server, yet I got "This organization has reached its limit of 5 registered gateways, which includes token endpoints". What now?**

Open the **Gateways** table, find a row that is no longer used, and remove it first. Then connect the authorization server again on the **Federated agent access** page, under **Claude Tag** in the admin settings sidebar.

You saw a gateway message because Claude Tag counts authorization server token endpoints toward the same cap of 5 registered gateways. A good place to look for an unused row is any server someone removed earlier: its audience address stays registered as a gateway until that row is removed from the **Gateways** table as well.